**Q: What does `external_key_id` on the `anthropic_workspace` data source mean?**

In the Anthropic Terraform provider, `external_key_id` is a String giving the ID of the customer-managed encryption key (CMEK) configuration to use for the Workspace. When it is set, data stored for that Workspace is encrypted with the key the configuration references. There is a precondition: setting the field requires CMEK to be enabled for your organization. The key configurations themselves are created with the External Keys API. On the `anthropic_workspace` data source the attribute is read-only, so the data source reports the Workspace's value rather than accepting one.